**I set `remaining` on the call right after my summarizer ran, then dropped it from later calls, figuring it was a one-time sync. Was that right?**

No, keep sending it. With task budgets on the Claude API (beta, enabled by `task-budgets-2026-03-13`, on models such as `claude-opus-5-6`), the `remaining` value you computed after client-side compaction belongs on every request from then on, not just the one that compacts. The field defaults to `total` whenever it's omitted, and the server has no memory of the budget spent on messages you removed. If you compacted away 45,000 tokens of a 128,000 budget, each later request carries:

```python
"task_budget": {"type": "tokens", "total": 128000, "remaining": 128000 - 45000}
```

Change the value only when you replace the history again.